Comparing, backtesting and cancelling are the actions named in a group of tools that Claude has for evaluation runs when testing MCP (Model Context Protocol) servers. Comparison is `compare_eval_run`, cancellation is `cancel_eval_run`, and backtesting has two tools, `backtest_eval_run` and `backtest_eval_run_judge`. They are part of the tool list of the MCPJam connector, offered in the Claude marketplace to people with an MCPJam account and project access.